**Q: Are the browser and desktop automation classes in Anthropic's SDKs generally available yet? And which API do I call them through?**

They're still in beta. The browser toolset and the computer toolset, which ship in the Python and TypeScript SDKs and let Claude operate a browser or desktop through a driver you supply, work with select models only. The API is the Messages API, and that holds on every platform that supports them: the Claude API, Amazon Bedrock, Claude Platform on AWS, Claude Models on Google Cloud (Anthropic managed or Google managed), and Microsoft Foundry. Each one lists the Messages API with beta status. In Python, the tool runner that drives the loop is `client.beta.messages.tool_runner`; in TypeScript it is `client.beta.messages.toolRunner`. Check the model list for your platform, because it varies.